On a field trip, a botany student photographs a diagram on an interpretive sign and wants to ask about it right away. His hands are cold, and he would rather speak the question than type it.

The Claude mobile apps fit this moment, because they offer additional features like photo analysis and voice dictation. For iOS, the app comes from the App Store and requires iOS 17.0 or later. For Android, it comes from the Google Play Store and requires Android 8.0 Oreo or later.

As a Claude for Education user, he signs in with the same university account that he uses on the web version. He can then have Claude analyze the photo and dictate his question aloud.